Four tools with names starting `core_list_` (`core_list_sandboxes`, `core_list_dataviews`, `core_list_orgs` and `core_list_sub_orgs`), three starting `core_set_` (`core_set_sandbox`, `core_set_dataview` and `core_set_sub_org`), one called `core_switch_org` and one called `ask_aep_agent` add up to a set of nine. That set is the full tool list shown on the Claude marketplace page for the Adobe CX Enterprise Coworker plugin.